**How to ask for a test plan with Anthropic's Engineering plugin**

The Engineering plugin in Anthropic's GitHub repository anthropics/knowledge-work-plugins includes a skill called `testing-strategy`, stored at `engineering/skills/testing-strategy/SKILL.md`. Its job is to design test strategies and test plans that weigh coverage against speed and maintenance.

**Step 1: Install the plugin.** The plugin is designed primarily for Cowork, Anthropic's agentic desktop application, and also works in Claude Code. These commands add the marketplace and install it:

```bash
claude plugin marketplace add anthropics/knowledge-work-plugins
claude plugin install engineering@knowledge-work-plugins
```

**Step 2: Phrase the request.** The skill's description lists five trigger phrases:

- "how should we test"
- "test strategy for"
- "write tests for"
- "test plan"
- "what tests do we need"

Those exact words are not the only route. The description also says the skill applies when the user needs help with testing approaches, coverage or test architecture.

**Step 3: Check the result against the expected contents.** The skill instructs Claude to deliver a test plan with four elements:

1. What to test.
2. The test type for each area.
3. Coverage targets.
4. Example test cases.

One further instruction goes beyond the plan itself: Claude is to identify gaps in existing coverage. A response that follows the skill therefore addresses both the tests to be written and the places where the current tests fall short.